Rewriting a system prompt, altering tools or editing earlier messages mid-conversation touches context that Claude's past reasoning may be linked to. On some models in the Claude API, a thinking block doesn't stand alone but is tied to the system prompt, tools and messages ahead of it. The models concerned are those with preserved thinking.